**Q: What changed with the Artifact tool in Claude Code 2.1.275? I mostly care about sharing and working on pages other people made.**

Two changes concern sharing. First, the Artifact tool's publish and read results now say who can open the page and what the owner's Share menu offers. Second, the tool's guidance was improved so that Claude updates a shared artifact in place when you were given edit access to it, instead of publishing a separate copy.

A third change shows up when you publish something new. On a first publish, the tool asks for a one-word tab icon, which replaces the emoji favicon it asked for before.